`flutter run -d <device-id> --debug --no-resident` is the command that the Zoom plugin's Flutter setup guide uses to run a Zoom Video SDK app on a physical Android phone. It comes after the phone has been paired and connected over ADB, the Android Debug Bridge. The `<device-id>` placeholder is replaced with the identifier of the connected phone.

```bash
flutter run -d <device-id> --debug --no-resident
```